The platform steps in the credential order of the Anthropic CLI (`ant`) begin right after the Workload Identity Federation environment variables. The first match wins, and the sequence is:

1. Claude Models on Google Cloud (Anthropic managed)
2. Claude Platform on AWS
3. Microsoft Foundry (`ant` 2.6.0 or later)
4. Amazon Bedrock (`ant` 2.15.0 or later)

Only when nothing earlier has matched does `ant` fall back to the active or default profile on disk.